**Refactoring guide: retiring a manual loop in favor of the TypeScript tool runner**

Many TypeScript agents on the Claude Messages API carry a hand-written loop whose jobs the SDK tool runner (beta) already does. The runner calls the API, executes tool functions and returns results until Claude stops calling tools. Map the old code across piece by piece.

**Schemas.** Keep existing JSON Schema definitions and hand them to `betaTool()`; converting to Zod is unnecessary. Python's `@beta_tool` likewise accepts raw JSON Schema without Pydantic, and other SDKs work from plain structs, maps or classes.

**End-of-loop detection.** Delete it. The last message yielded is the final response. Where nothing happens between turns, `runner.runUntilDone()` runs the loop in one shot; its counterparts in other SDKs are `runner.until_done()` and `RunToCompletion()`, and most SDKs have one.

**Error handling and result rewriting.** Neither requires owning the loop. `generateToolResponse()` lets you inspect a result before it returns to Claude, and a result can be changed before it goes back, for instance to add `cache_control`.

**Refusing calls.** This piece needs care. Human-in-the-loop approval is a case for keeping the manual loop. If you move to the runner anyway, gate inside the tool's run function or take over the turn. This take-over is incomplete:

```typescript
runner.pushMessages({ role: "assistant", content: message.content });
```

The tools still execute. Denial takes a second message whose content answers every call with a `tool_result`:

```typescript
runner.pushMessages(
  { role: "assistant", content: message.content },
  { role: "user", content: toolResults }
);
```

PHP's `$runner->pushMessages` follows the same two-message rule.